**Finding the right Claude Code control in VS Code**

A VS Code user who doesn't want the Escape key to stop Claude turns off `claudeCode.escapeStopsClaude`. Letting one's own message scroll away, instead of staying pinned, is the job of `claudeCode.pinPrompt`. The point at which the context indicator appears is governed by `claudeCode.contextUsageThreshold`. To see running workflows on the agent map, the command is `/workflows`, and to fork a conversation after its last reply, it is `/fork`. All five arrived in the VS Code extension with Claude Code 2.1.330.